**Q: A teammate told me the Zoom Meeting SDK for Linux can hand us each person's audio separately instead of only one combined track. Is that true? And what formats should our pipeline expect?**

Your teammate is right. According to the Zoom plugin's `meeting-sdk/linux` skill (repository anthropics/knowledge-work-plugins), the Zoom Meeting SDK for Linux can capture raw audio either mixed or per user. The audio format is PCM at 32kHz. Raw video frames come as YUV420 in a contiguous planar format. A pipeline fed by the bot should therefore be ready to read 32kHz PCM for sound and contiguous planar YUV420 frames for video. The skill notes that the Meeting SDK requires `StartRawRecording()` to reach this raw data.